**Q: Since I'm attaching memory, shouldn't my session-create request carry the `agent-memory-2026-07-22` beta header? I set headers by hand in Python.**

It shouldn't. Attaching a memory store is part of creating a Claude Managed Agents session, and session endpoints use `managed-agents-2026-04-01`. The `agent-memory-2026-07-22` header belongs on memory store calls, where sending both headers together returns a `400`. Amazon Bedrock is the exception: memory store requests there also use `managed-agents-2026-04-01`, so don't send the memory header.

This Python call starts a session with a writable store:

```python
session = client.beta.sessions.create(
    agent=agent.id,
    environment_id=environment.id,
    resources=[
        {
            "type": "memory_store",
            "memory_store_id": store.id,
            "access": "read_write",
            "instructions": "User preferences and project context. Check before starting any task.",
        }
    ],
)
```

Here `store.id` is the `memstore_...` ID returned when the store was created. Memory stores are in beta.